Heap memory mode is the choice for all three kinds of raw data (video, share and audio) in the Windows Video SDK example of the Zoom plugin in Anthropic's `knowledge-work-plugins` repository:

```cpp
params.videoRawDataMemoryMode = ZoomVideoSDKRawDataMemoryModeHeap;
params.shareRawDataMemoryMode = ZoomVideoSDKRawDataMemoryModeHeap;
params.audioRawDataMemoryMode = ZoomVideoSDKRawDataMemoryModeHeap;
```

The same example points the SDK at Zoom with `domain = L"https://zoom.us"`, turns logs on with `enableLog = true`, and prefixes log files using `logFilePrefix = L"zoom_video_sdk"`. All six assignments are made on `params`, a variable whose type is `ZoomVideoSDKInitParams`.